When an evaluation of Claude-generated summaries comes back short of a perfect score, the useful question is how the output compares with human work on the same documents. Summarization is a complex task, and the fair yardstick is the quality a person could reach by doing it themselves; 100% accuracy is the wrong target. This human-performance benchmark is advice from the conclusion of "Summarization with Claude", the Claude Cookbook guide published in August 2024.